Changing a member's access to the Security posture page in claude.ai, for example moving a custom role from **Can manage** to **Can view**, alters what that person can do on the page. It does not serve as a control on calls to the Compliance API. In answering a call, the Compliance API looks at no member's access to that page.